Hours instead of years is how an unnamed speaker describes the time saved when Alberta's government used AI to find and fix vulnerabilities across its systems. The comparison is the speaker's own claim, offered as an example of "what responsible government looks like in the AI era." It appears among the testimonials on Anthropic's Claude for government page.